Before concluding that an organization spent nothing on Claude, rule out other reasons the beta Usage and Cost Analytics API returned no rows. Check for typos in `models[]` and for IDs that don't exist, since these match nothing instead of failing. For a Claude Enterprise organization, filtering by `service_tier`, `workspace_id` or `api_key_id` has that same silent effect. Also consider that the whole range may still be awaiting data, a state that shows up as empty `data` with `data_refreshed_at: null`.